`apiKey: null` now clears the key on the AWS and Bedrock clients in the v1 TypeScript SDKs for Claude. With the key cleared, the client signs its requests with AWS credentials.

```typescript
const client = new AnthropicBedrock({ apiKey: null });
```

`AnthropicBedrock` also moved the property that holds its key. It was `client.authToken` in v0 and is `client.apiKey` in v1, so code that reads the key has to follow.